Priya runs her company's Claude Code runners and wants the service that holds their Anthropic tokens to live in Kubernetes. She was about to invent a startup command and run the container as root.

That service is the self-hosted Agent Proxy (public beta), which Claude Code runners register through by default once they have its address, and which keeps their Anthropic tokens in memory. Priya doesn't need a new startup recipe. In the pod, she uses the command and settings from the proxy's example systemd service file for a VM. She runs them as the proxy's non-root user and supplies the files that the proxy reads.

A pod is appropriate only if, apart from the cluster's own controllers and administrators, nothing else can read the proxy's secrets or change it. If Priya can't confirm both conditions, she should use a VM.